A senior associate checking a colleague's AI-assisted privacy memo has three worries. She cannot tell which citations need a second look, she fears privileged material could be exposed, and she does not want anything sent out without someone approving it.

The README of Claude for Legal's `privacy-legal` plugin, from Anthropic, describes a safeguard for each. Citations carry a tag showing their source, so she can see which came from a research tool and which still need checking. Privilege markers are applied conservatively, so that nothing is waived by accident. Consequential actions, namely filing, sending and executing, are gated behind explicit confirmation. The README also treats every output as a draft for attorney review, so verifying the citations that need checking remains her job.